A gcloud access token can authorize the deletion of an external key config when Claude is used through Google Cloud. The output of `gcloud auth application-default print-access-token` becomes the Bearer token, and the URL names the project, the `global` location and the key's ID.

```bash
curl https://claude.googleapis.com/v1/projects/$ANTHROPIC_GOOGLE_CLOUD_PROJECT/locations/global/claudeOrganization/invoke/v1/organizations/external_keys/$EXTERNAL_KEY_ID \
    -X DELETE \
    -H 'anthropic-version: 2026-10-21' \
    -H "Authorization: Bearer $(gcloud auth application-default print-access-token)"
```

This curl command is how Delete External Key is called on Google Cloud (Anthropic managed). A config that a workspace references can't be deleted.